**Upgrading from Claude Sonnet 5.5 to Claude Sonnet 5.6: check the thinking value**

Swapping the model from Claude Sonnet 5.5 to Claude Sonnet 5.6 can break a Claude API request that had up-front thinking turned off. The culprit is this setting, which no model besides Claude Sonnet 5.5 supports:

```json
{"thinking": {"type": "between_tools"}}
```

The failure is a 400 `invalid_request_error` beginning `"thinking.type.between_tools" is not supported for this model.` Send the upgraded request without `thinking` at all, or with a thinking type the new model takes. In C# and Go SDK code, the field to edit is `Thinking`.